The Breezing connector, which gives Claude access to the crypto accounting software Breezing, has a group of tools for calculation and reporting. Balances are covered by `balances_calculate` and `balances_get`, and net gain or loss is covered by `ngl_calculate`. The reporting tools include `reports_create_account`, `reports_create_explorer_balances` and `reports_create_token`.